Six callbacks have to be implemented by a video container listener in a Custom UI app on Zoom Windows Meeting SDK v6.7.2.26830. Four of them receive an `IVideoRenderElement*`, the pointer to a video render element:

```cpp
void onRenderUserChanged(IVideoRenderElement* pElement, unsigned int userid) override;
void onRenderDataTypeChanged(IVideoRenderElement* pElement, VideoRenderDataType dataType) override;
void onVideoRenderElementDestroyed(IVideoRenderElement* pElement) override;
void onSubscribeUserFail(ZoomSDKVideoSubscribeFailReason fail_reason, IVideoRenderElement* pElement) override;
```

The other two deal with layout and window messages:

```cpp
void onLayoutNotification(RECT wnd_client_rect) override;
void onWindowMsgNotification(UINT uMsg, WPARAM wParam, LPARAM lParam) override;
```

The Zoom plugin's Virtual Method Implementation Guide lists all six as the required methods of `ICustomizedVideoContainerEvent`.